Rafael, a QA lead, wants an automated reviewer that can use tools to check work in Claude Code. He hasn't decided where to put it: before a tool runs, when a task is marked done, or when Claude stops. He needs to know which moments allow it.

What he describes is an agent hook (`type: "agent"`), which spawns an agentic verifier with tool access. Hooks attach to events in Claude Code's lifecycle, and twelve events support all five hook types (`command`, `http`, `mcp_tool`, `prompt`, and `agent`): `PermissionDenied`, `PostToolBatch`, `PostToolUse`, `PostToolUseFailure`, `PreToolUse`, `Stop`, `SubagentStop`, `TaskCompleted`, `TaskCreated`, `TeammateIdle`, `UserPromptExpansion`, and `UserPromptSubmit`.

All three of Rafael's candidates are on that list, as `PreToolUse`, `TaskCompleted`, and `Stop`. On any of them he could also use a `prompt` hook, where an LLM evaluates whether to allow or block the action.